A shipping-label service loses its connection to an agent, reconnects, checks the latest idle event and finds nothing to answer. A label request is nevertheless stuck.

With async tools in Claude Managed Agents, a call can wait on the client while the session is `running`, so the latest idle might not list it. A stream sends only new events, so look in the history. In Python:

```python
history = [e for e in client.beta.sessions.events.list(session.id) if e.processed_at]
```

Keep a set of handled event IDs so that no call starts twice. An in-memory set is empty after a process restart, and the history also lists answered calls, so check the service's own record before starting anything. For a recorded call, send its result once it's available. If the work was lost, send an error result (`"is_error": True`) saying that the outcome is unknown.